A lawyer at a software vendor remembers an EU AI Act article number from an earlier reading and sees the same number in a draft assessment. She wonders whether the match is enough.

Anthropic's aia-generation skill, in the ai-governance-legal plugin, says it is not. The skill notes that EU AI Act article numbers in particular shifted during consolidation, so every pinpoint citation to the Act should be verified against the Official Journal text. The Act itself is Regulation (EU) 2024/1689.

When such a citation comes from model knowledge, the skill has Claude tag it `[verify-pinpoint]`, the tier for article numbers, annex references and similar pinpoints, which the skill says carry the highest fabrication risk. Her step is to open the Official Journal text and confirm each number there.